**`thread_not_found`, `thread_already_continued`, `thread_continue_in_flight`**

These three error codes belong to Claude API message threads, the beta feature (`message-threads-2026-08-12`) that keeps a conversation on the server. A request sent with `"thread": {"type": "continue", ...}` can fail with any of them, and each one signals that the thread can't be continued. The code sits in the error body at `error.details.error_code`. With the Python SDK, where `e` is the caught exception, it can be read like this:

```python
details = e.body.get("error", {}).get("details") if isinstance(e.body, dict) else None
code = (details or {}).get("error_code")
```